**Code review nit: "handle the case where no text block exists"**

*My reviewer left that comment on a PHP function that decodes Claude's JSON. Is there a compact way to do it?*

One expression covers both the search and the failure. In the Claude PHP SDK, a structured outputs reply (JSON that follows your schema) lives in a text block within `$message->content`. Find it with `array_find` and an `instanceof` test, then attach `?? throw`:

```php
$textBlock = array_find(
    $message->content,
    static fn ($block): bool => $block instanceof \Anthropic\Messages\TextBlock
) ?? throw new \RuntimeException('Expected a text block in the response.');

$contact = json_decode($textBlock->text, associative: true);
```

When no block is an `\Anthropic\Messages\TextBlock`, the `\RuntimeException` is raised with that message, and execution never reaches `json_decode()`. When one is found, decoding proceeds as usual.